**Got `Couldn't tell whether --bg is a flag or text here`. Did anything start? How do I fix it?**

Nothing started. Claude Code prints that error and exits when the position of `--bg`, the flag that launches a background session, is ambiguous, for example after a run of combined short flags.

Claude Code reads a whole argument as the flag only where a flag can stand. That means before any bare `--` separator, and not in a spot where another flag is expecting its value. An argument after `--`, or one sitting in another flag's value position, isn't read as the flag.

The fix is to put the flag first and the prompt after it:

```bash
claude --bg "<prompt>"
```